**Limiting `web_fetch` URL sources to named custom tools**

An agent can have just a named set of tools contribute the URLs that its `web_fetch` tool may fetch. That set runs from 1 to 128 entries with no repeated name. Allowing no tool's results takes "none", because a list with zero entries is rejected. The Anthropic Terraform provider's `anthropic_beta_agents` data source exposes the set under `client_tool_results`, which covers custom tools' results, as the read-only list:

```
web_fetch.url_sources.client_tool_results.only.tools
```